A genealogy website plans to let members summarize long family-history manuscripts, and the capacity spreadsheet predicts a launch-day peak of 3.5 million input tokens and 300,000 output tokens per minute. The developer wants to know whether that peak fits and who has to sign off.

The site uses Claude in Amazon Bedrock (the `bedrock-mantle` endpoint), where quota is measured in tokens per minute (TPM). The default is 2 million input TPM, so the predicted input peak does not fit without an increase. The developer can request as much as 5 million input TPM and 500,000 output TPM with no additional approval from Anthropic, and both projected figures fall under those ceilings.

Requests per minute (RPM) are limited separately. AWS enforces RPM limits on the Bedrock side, and AWS Support adjusts them.